`webhooks().unwrap(...)` under `client.beta()` handles an incoming Claude Managed Agents (beta) webhook in a single call of the Anthropic Java SDK. It checks the signature, checks the timestamp and parses the event, which becomes its return value. When it cannot do so, it throws `AnthropicWebhookException`. Here `rawBody` is the request body as received and `requestHeaders` is a `Map<String, List<String>>`.

```java
var webhookEvent = client.beta().webhooks().unwrap(UnwrapWebhookParams.builder()
    .body(rawBody)
    .headers(Headers.builder().putAll(requestHeaders).build())
    .build());
```